**Making an internal code review plugin mandatory**

Suppose an organization wants everyone using Claude Desktop on 3P to have its internal code review assistant, with no option to uninstall it. The administrator deploys the plugin as a `code-reviewer` folder inside the system-wide `org-plugins/` directory and writes a manifest with four fields: `name`, `version`, `description` and `installationPreference`. The fourth, set to `"required"`, is what makes the plugin mandatory. Saved as `.claude-plugin/plugin.json` in the plugin's folder, the file reads:

```json
{"name": "code-reviewer", "version": "1.0.0", "description": "Internal code review assistant", "installationPreference": "required"}
```